**Q: I assumed the AI Fluency Framework always has to be taught starting from Delegation. My graduate students already use AI daily. Am I allowed to jump around?**

Yes, and Claude Academy's course on teaching AI Fluency has a name for it: the non-linear approach. You start at any of the four competencies (Delegation, Description, Discernment or Diligence) and move flexibly between them. The fixed order that begins with Delegation belongs to the linear approach, which is only one of four options and works best for beginners who need structure. More experienced students such as yours benefit from the non-linear approach because it reflects real-world complexity. For a group new to AI, the linear sequence remains the better fit.